Code that checks the length of a Voyage AI embedding may find 256 integers where the embedding has 2048 dimensions. That 1/8 ratio is expected when single-bit values have been bit-packed, since each 8-bit integer in the list carries eight of them. Read directly as unsigned `uint8` numbers, the bytes are the result of `output_dtype="ubinary"`. Shifted down by 128 into signed `int8` numbers, a scheme called offset binary, they are the result of `output_dtype="binary"`. Only supported models offer these data types.